**`messages=messages`: passing a growing history to the Claude API (Python)**

`messages=messages` hands `client.messages.create` one Python list that holds an agent's whole conversation. The list begins with the user's request, and later turns are appended to it. It is not reconstructed for each call. Because the same list goes out every time, each request includes the complete earlier context.

```python
messages = [{"role": "user", "content": "Check what I have on March 30, 2026."}]

response = client.messages.create(
    model="claude-opus-5-6",
    max_tokens=1024,
    tools=tools,
    messages=messages,
)
messages.append({"role": "assistant", "content": response.content})
```